A token total can cover less than the request held. Picture a history of three turns with `claude-opus-5-6` in which your code added a `system` prompt late, so two earlier thinking blocks no longer match the content before them. If the Claude API drops those two blocks while counting, their tokens are missing from the result. One way to reach this outcome is to send token counting the beta header `anthropic-beta: thinking-binding-controls-2026-08-01` with `prefix_mismatch_behavior` set to `"drop_block"`. No list of the excluded blocks comes with the count.